**Which pattern prints Claude's reply? A guide by SDK language**

After a Claude Messages API call returns a message, the way to reach its text depends on the Anthropic SDK in use. In each snippet below, `message` (or `$message`) is the value that the SDK's `create` call returned. A content block is one element of that message's content, and a text block is an element that carries text.

**If you write Java,** walk through `message.content()` and ask each block for its optional text. No class check appears in the loop, since `ifPresent` skips a block whose `text()` is empty.

```java
for (var block : message.content()) {
    block.text().ifPresent(textBlock -> IO.println(textBlock.text()));
}
```

**If you write PHP,** import `Anthropic\Messages\TextBlock` and test each element of `$message->content` against that class.

```php
use Anthropic\Messages\TextBlock;

foreach ($message->content as $block) {
    if ($block instanceof TextBlock) {
        echo $block->text . PHP_EOL;
    }
}
```

**If you write Ruby,** the class test is `is_a?`, and the class is `Anthropic::Models::TextBlock`.

```ruby
message.content.each { |block| puts block.text if block.is_a?(Anthropic::Models::TextBlock) }
```

**If you write Rust,** skip the loop. The message itself has a `text()` method whose result can go straight to the print macro.

```rust
println!("{}", message.text());
```

These four snippets fall into three styles. PHP and Ruby filter on the block's class, Java relies on an optional accessor per block, and Rust reads from the message directly. When porting between them, note that Java calls `text()` twice, first on the block and then on the text block it yields, whereas PHP reads `text` once as a property.